The "Fast Decision Tree" in the Video SDK React Native runbook of the partner-built Zoom plugin (anthropics/knowledge-work-plugins) maps symptoms to likely causes. Its first entry reads: "Join fails immediately -> invalid/expired token or session field mismatch." The token in question is the session JWT token that the backend generates, and the session fields that the runbook names are `sessionName`, `userName` and role type.